Bruno wrote a Claude Code mod that shows the current git branch above the prompt, and he has started drafting a shell script to install it and a text file to track release numbers. He assumed a mod needed its own distribution machinery.

It doesn't, because a mod is a Claude Code plugin: one with an entry file, the hooks module, whose JavaScript or TypeScript functions run when events happen. Bruno records the version in the plugin's manifest, `plugin.json`. The people who use the mod install it and update it with the `/plugin` commands in Claude Code.

How he gets it to them depends on the audience, from sending the directory to a few people to listing it in a marketplace. Before sharing, he runs `claude plugin validate` on the mod's directory. Mods need Claude Code v2.1.287 or later.